**We installed self-hosted Claude Managed Agents a while ago and haven't touched the version since. Can I start using risk detection on it as is?**

That depends on your release. Risk detection, which reviews agents' sessions and reports risks, needs a self-hosted Claude Managed Agents release that includes it. If yours doesn't, upgrade the server to one that does. Next, check who will do the setup: turning on risk detection in the console on your server takes the `admin` role, so either you hold that role or someone who holds it does the clicking. The server's inference credential must also be able to call Claude Haiku 5.5 (`claude-haiku-5-5`) at your inference provider.